Printing `{"name":"John Smith","email":"john@example.com","plan_interest":"Enterprise","demo_requested":true}` from C# takes a short LINQ chain once a raw-schema request for Claude's structured outputs (schema-following JSON) has returned. In the Claude C# SDK, `await client.Messages.Create(...)` yields content blocks. Each is unwrapped through its `Value`, narrowed to `TextBlock`, and the first is kept. Its `Text` then becomes a `JsonElement` via `JsonSerializer.Deserialize<JsonElement>(textBlock.Text)`.

```csharp
var first = response.Content
    .Select(block => block.Value)
    .OfType<TextBlock>()
    .FirstOrDefault();

if (first is { } textBlock)
{
    Console.WriteLine(JsonSerializer.Deserialize<JsonElement>(textBlock.Text));
}
```